Ten minutes remain before a developer shares test results for a ferry-timetable assistant, covering the original prompt and two rewrites. Reading every case is impossible, and a glance at the front page could miss broken views underneath.

The claude-api skill's eval `report.html` is verified by opening it and drilling into samples. In the full viewer built by `build-report.mjs`, the developer clicks:

- at least two examples in the Transcripts tab, looking for proper turn bubbles and tool cards
- one passing case and one failing case in the Eval table, where each declared metric column should show a number and not a dash
- every non-baseline row in the Summary table, when there is more than one variant, to see a diff and a rationale

With two rewrites, the last item means two rows. The purpose is to catch render bugs before anyone else opens the file.